A digital workplace manager rolled out an AI assistant months ago, yet most staff rarely open it. She suspects the problem is that it can't see the tools people work in every day.

Workato's internal experience, reported in Anthropic's case study, supports that suspicion. After Workato connected Claude to its internal business systems through MCP, its employees' adoption of Claude increased by more than 700%. The case study's headline states the result as a 7x increase in employee adoption after deploying MCP servers, the connections that give Claude access to business data. Usage spiked dramatically once Workato activated MCP servers for Gong, Salesforce and its internal data systems. These numbers describe Workato's own workforce, and the timing of the jump followed the activation of those specific connections.